`aws configure export-credentials`, run with AWS CLI version 2, loads an AWS profile's credentials into your shell. For Claude Managed Agents on Amazon Bedrock (beta), it is the fallback when the SDK client can't get your role's credentials and upgrading to the latest SDK hasn't helped. Substitute your profile's name for `my-profile`:

```bash
eval "$(aws configure export-credentials --profile my-profile --format env)"
```

The exported credentials take priority over `AWS_PROFILE` in that shell. After they expire, rerun the command and restart your program.